**Triple Whale plugin for Claude**

The Triple Whale plugin is listed in the Claude marketplace on claude.com. It connects Claude to Triple Whale, and its listing carries the tagline "Analyze your real-time data across every channel". Once the connection is made, a user can put questions about their business to Claude in plain language, and those questions can cover every channel.